Spending jumped one afternoon, and a site reliability engineer at a gaming studio wants to see Claude API costs hour by hour to find when it began. He notices that the studio's reporting job sends a time-granularity setting and wonders whether he can shrink it to an hour.

With the legacy Get Cost Report endpoint, `GET /v1/organizations/cost_report`, he can't. Its optional `bucket_width` query parameter sets the time granularity of the response, but `"1d"` is both the default and the only accepted value. Costs from this endpoint arrive in daily buckets, so it can show which day was expensive, not which hour.

```bash
curl -G https://api.anthropic.com/v1/organizations/cost_report \
    -H 'anthropic-version: 2026-10-21' \
    -H "Authorization: Bearer $ANTHROPIC_API_KEY" \
    -d 'starting_at=2025-08-01T00:00:00Z' \
    -d 'bucket_width=1d'
```

Leaving out `bucket_width` gives the same result. The endpoint belongs to the legacy Usage and Cost API; new integrations should use `GET /v1/organizations/analytics/cost`.